**Portfolio performance review workflow in Claude**

The portfolio performance review workflow uses Claude to analyze an existing portfolio and create performance reporting for quarterly reviews. Its output is an interactive dashboard suitable for internal review or client reporting. Claude Academy's example covers a concentrated technology portfolio, but the approach scales to any holdings where data is available. Like Claude's other financial workflows, it assumes a project workspace exists and the necessary data integrations are enabled.